Sazabi's connector for Claude can pull production context into a coding session. According to the Claude marketplace listing, the purpose is to let Claude fix bugs with the real errors and stack traces in hand. Sazabi itself is an AI-native observability and security platform that ingests logs and traces from across a user's stack.